**Does Claude Pro ever go on sale, and how would I hear about it?**

Anthropic occasionally runs limited-time promotions on Claude plans. When one is available, it is typically announced through Anthropic's official channels, so follow the official social media accounts or sign up for the newsletter to be notified of special offers.

A promotion is different from a standing discount, and Anthropic has no standing discounts available upon request. You can't get a lower Pro price just by asking, and the Support team cannot issue one-off discounts or coupons. If you'd rather not wait for a promotion, the annual Pro subscription is billed once yearly at a discounted rate.